When an agent such as Claude Code runs `tau2` or `pip install` in a new Bash tool call and lands on the system Python, a lost activation explains it. In most harnesses the working directory survives from one call to the next, while the effect of `source .venv/bin/activate` is gone. Calling `.venv/bin/pip` and `.venv/bin/tau2` by absolute path avoids the problem, and so does joining each command to the activation with `&&`. This warning is one of the checkpoints in `rightmodel/TAU_BENCH_SETUP.md`, Anthropic's τ-bench setup guide.